**First time publishing a brand-new plugin, and the create call ended in `registration_pending`. Which call do I make next?**

Create a version, and not a second create. The Plugins API has already made the plugin and stored your files; only the registration of its skills with claude.ai is unfinished. Sending Create a plugin again returns `409 plugin_name_taken`.

Take the ID in `details.plugin_id` from the error and upload the same files as a version of that plugin, which runs the registration again. Do this even if the error response has `x-should-retry: false`, and even if the first version's content scan is still `processing`. When the new upload succeeds, continue with the version in its response. That version is normally served at once, so members can lose the plugin to content scanning.